The `/claude-api build-eval` workflow in the claude-api skill produces an eval for a Claude-powered app: input examples, a runner that executes the app on each one, and a grader for the outputs. Its recommended ending is to commit that eval to the repository. An eval has value only if it can be run again, whether against the next model, on next quarter's traffic or after the next prompt rewrite. The "Don't commit" choice exists for a one-off eval that the user has no plan to rerun.